What has to exist before an agent can take a task such as writing a Fibonacci script? In Claude Managed Agents (beta), two things come first: a definition of the agent (model, system prompt, tools) and a definition of its sandbox. A session then ties them together by ID, and the last step is opening a stream, sending a user event and handling the events that come back. In the Python SDK the first three steps are `client.beta.agents.create`, `client.beta.environments.create` and `client.beta.sessions.create`, in that order.